**Relative-path plugins in a local marketplace (Claude Code)**

A marketplace added from a local path can list a Claude Code plugin by relative path. Such a plugin loads in place: Claude Code reads it from its source directory rather than from a cache copy. Both conditions apply together. The marketplace is one you added from a local path, and the plugin's listing in that marketplace uses a relative path.